**Member requests to admins in the Compliance API feed**

A member who asks for admin action, for example by requesting the Developer role, can be followed through the Claude API's `GET /v1/compliance/activities`. Requests for seat upgrades, role upgrades, limit increases, joining the org and end-user invites are logged as `admin_request_created`. The approval or dismissal follows as `admin_request_resolved`, including in cases where nothing else about the member changed. An admin's decision on pending member requests to enable an MCP connector has its own type, `admin_connector_request_resolved`.